# Delegation in the AI Fluency framework

Claude Academy's course AI Fluency Framework Foundations teaches a set of core competencies for working with AI, and Delegation is the first of them. Delegation means making thoughtful decisions about who does which work. Some work you do yourself, some you do together with AI, and some you let AI handle independently. The competency also covers how those tasks get distributed.

Three key components make up Delegation.

**Problem Awareness** concerns the work itself. You have it when you clearly understand your goals and the nature of the work required to reach them. This understanding comes before you involve AI. Someone planning a meeting, for instance, works out what the meeting is meant to achieve and what preparation it takes.

**Platform Awareness** concerns the tools. It is knowledge of what different AI systems can do, and it takes in their limitations as well as their capabilities. Knowing only the strengths of a system gives you half of this component.

**Task Delegation** concerns the division of labor. It is the process of strategically splitting the work between humans and AI so that the strengths of each are put to use.

A short way to keep the three apart is to attach a question to each:

| Component | Question it answers |
|---|---|
| Problem Awareness | What am I trying to achieve, and what work does that involve? |
| Platform Awareness | What can different AI systems do, and where are their limits? |
| Task Delegation | Which parts go to me, which to AI, and which to both of us? |